How many words a web page needs is a question that one website audit answers without a number: the page needs enough to answer the question, and no target count is set. The stated reasoning is that "thin is a symptom, not the disease." This rule is the word-count check in the audit checklist of the seo-ai-visibility skill, which is part of Anthropic's Small Business plugin.